To verify the signatures on events and webhooks, a Zoom Team Chat app uses the secret token that Zoom Marketplace shows at Event Subscriptions -> Secret Token. The Zoom plugin, a partner-built Claude plugin in Anthropic's knowledge-work-plugins repository, names the `.env` key for that value in its Team Chat environment variable reference. The key is `ZOOM_SECRET_TOKEN`, and the reference lists its status as "Recommended".